Policies, connected systems, and conversation patterns change after an agent is built, and some workflows have to keep working every time regardless. Teams can watch those workflows, and confirm that their agents behave as intended, using tests derived from the requirements and edge cases recorded while the agent was being built. Cresta's agent builder, Conductor, produces these tests and keeps them within its evaluation module.